**Archiving an MCP tunnel is permanent**

Archiving, the action an Owner takes on a compromised MCP tunnel in Claude Enterprise, cannot be undone. An archived tunnel does not return to service. The organization has to add its connectors again afterward, and those connectors have new URLs rather than the ones they used before. An Owner should know both consequences before selecting **Archive** in the tunnel's three-dot menu.